A protocol writer drafted the opening sections of a trial last week and then edited them by hand. Today she starts the same stage again by mistake and worries about losing her changes. In the clinical-trial-protocol skill of the anthropics/healthcare repository, Step 2 (Protocol Foundation) handles the case where `waypoints/02_protocol_foundation.md` already exists by showing a warning:

```
Warning: Phase 2 appears to be already completed.
Files exist: waypoints/02_protocol_foundation.md
Would you like to:
  1. Skip Phase 2 and continue to Phase 3
  2. Regenerate Phase 2 (will overwrite existing content)
  3. Exit
```

Option 2 is the one that overwrites the existing content, so it would replace her edited text. To move ahead with what she has, she picks option 1 and continues to Phase 3; to stop, she picks option 3.